At a manufacturing firm, the security team set rules that stop Claude from reaching several upload sites from Slack. A tooling developer proposes sharing one admin key with a dozen engineers so that each can add hosts. He assumes they can't touch rules that the security team created.

The assumption is wrong for the Claude Tag API (beta, Claude Enterprise organizations only). These rules are domain entries, which allow or block Claude's network requests to named hosts. An Enterprise Admin API key with the `write:claude_tag` scope can allow new hosts. It can also delete block entries regardless of who added them, unless they are read-only entries, which the API can't update or delete. Anyone holding the key can therefore widen Claude's network access.

The firm should limit who holds such a key. Reading entries for an audit needs the `read:claude_tag` scope.